**I defined `send_to_user` but Claude Fable 5 almost never calls it**

*The schema is valid and the description is clear. Shouldn't that be enough?*

A definition alone isn't sufficient. Claude Fable 5 rarely calls `send_to_user`, the client-side tool for showing a message verbatim mid-task, unless the system prompt instructs it to. Pair the tool with elicitation language, meaning wording that tells the model when to use it:

```text
Between tool calls, when you have content the user must read verbatim (a partial deliverable, a direct answer to their question), call the send_to_user tool with that content. Use send_to_user only for user-facing content, not for narration or reasoning.
```

The first sentence gives the trigger, and the second limits the tool to content meant for the user.